**Design note: naming deployment targets for an agent loop on the Claude Messages API**

*Context.* Our team runs a custom agent loop on the Messages API, which gives direct prompting access to Claude models and suits fine-grained control. The deployment settings need a field that records where each installation reaches Claude. The first draft allowed four values: Anthropic, AWS, Google and Microsoft.

*Problem.* Four values lose information, because the Messages API is supported on seven separately named platforms, and two of the clouds account for more than one.

| Draft value | Platforms it would cover |
| --- | --- |
| Anthropic | Claude API |
| AWS | Amazon Bedrock; Amazon Bedrock (bedrock-runtime); Claude Platform on AWS |
| Google | Claude Models on Google Cloud (Anthropic managed); Claude Models on Google Cloud (Google managed) |
| Microsoft | Microsoft Foundry |

An installation marked "AWS" could be using any of three offerings, each of which has the Messages API available for all models. One marked "Google" could be on the variant that Anthropic manages or the variant that Google manages, and all models have Messages API support on both.

*Decision.* The field takes one value per platform, seven in total, spelled as in the right-hand column.

*Rejected addition.* We considered a lookup table that would say, for each pair of platform and model, whether the Messages API is supported. Every cell would hold the same answer, since the listed status is "Available" for all models on all seven platforms. The loop therefore has no such check.

*Limit of this note.* It records support for the Messages API itself. It makes no claim about the availability of other Claude Platform features that the loop may adopt later.